**Q: I'm about to set up the privacy-legal plugin from claude-for-legal and I like to come prepared. What will it ask me about our impact assessments, and does it actually do anything with my answers?**

Part 3 of the plugin's cold-start interview asks three things about privacy impact assessments (PIAs). First, what triggers a PIA at your company: every new feature, or only certain categories? Second, how long a good PIA is, put as "two pages or twenty". Third, who signs off: just you, or a review committee?

The answers are put to use. The `/pia-generation` skill takes your trigger, format, depth and sign-off as the default template for every PIA it drafts, so what you say in this part shapes the later drafts.